**Matching a Claude for M365 message to its connection**

A user who reads "Your organization's Vertex gateway didn't allow this request (HTTP 401)." in the add-in's chat pane is on Vertex AI with `gcp_base_url`. "Your organization's Foundry setup didn't allow this request (HTTP 401)." comes from a Microsoft Foundry connection, while "Your organization's gateway didn't allow this request (HTTP 401)." comes from an LLM gateway. The remaining third-party connections show "Authentication failed. Please sign out and sign back in." Each wording is the Claude for M365 form of 401 Unauthorized.